# Code review: moving `search_knowledge_base` to a live endpoint

This review covers a Python change in a project built on the Claude Agent SDK workshop (anthropics/agent-sdk-workshop). The author replaced the mock JSON lookup in the `search_knowledge_base` tool with a call to a real search service, made the call with the `requests` library, and added no exception handling.

**Approved: the signature.** The `@tool` decorator still carries the same name, description and input schema, and only the function body was rewritten. Those three items are the tool's contract, so keeping them fixed means the agent's behavior stays the same while the data comes from somewhere new.

**Change requested: the HTTP client.** A `@tool` handler is declared with `async def`, and a `requests` call inside it blocks the event loop. Switch to `httpx.AsyncClient` and `await` the request.

**Change requested: failure handling.** A live service will sometimes time out, rate-limit the caller or answer with a 500. As written, an exception from such a failure escapes the handler, and an uncaught exception crashes the agent. An error message placed in the result's `text` field, such as "search failed, try again", is something the agent can work with. Wrap the request like this, where `client` is the `httpx.AsyncClient`, `...` stands for the URL and request options, and `_text_result` is the workshop helper that returns text as the tool result:

```python
try:
    resp = await client.get(...)
    resp.raise_for_status()
except httpx.HTTPError as e:
    return _text_result(f"Search failed: {e}. Try a different query.")
```

Keep the `resp.raise_for_status()` call inside the `try` block so that error responses reach the `except httpx.HTTPError` branch and are returned as a message rather than raised.